**Q: I cloned the Daily brief quickstart and can't find a server to start. What do I need to keep running?**

Nothing has to stay running. The Daily brief quickstart, found at `managed-agents/daily-brief` in the anthropics/claude-quickstarts GitHub repository, is a scheduled deployment on Claude Managed Agents, not an app. It has no long-running process. A cron schedule starts each run, in which the agent reads Slack channels and GitHub pull requests and posts one short brief to a Slack channel.

What you do need is two command-line tools: the `ant` CLI at version 2.0 or later, which applies the project's resource files, and `jq`.